`TableOfContents` is the class in the `docx` JavaScript library that inserts a table of contents (TOC) into a Word document. The DOCX Library Tutorial (`docx-js.md`), part of the docx skill in the resume-generator demo of anthropics/claude-agent-sdk-demos, constructs it with a title and two options, `hyperlink` and `headingStyleRange`:

```javascript
new TableOfContents("Table of Contents", { hyperlink: true, headingStyleRange: "1-3" })
```

A TOC requires headings, and the tutorial marks one rule as critical: heading paragraphs must use `HeadingLevel` only. Adding a custom `style` to them breaks the TOC.

```javascript
new Paragraph({ heading: HeadingLevel.HEADING_1, children: [new TextRun("Title")] })
```